**Q: What do the red, yellow and white dots mean in a litigation-legal chronology?**

They are significance tags. The chronology skill in Anthropic's claude-for-legal litigation-legal plugin has Claude rate every event against the case theory, in three tiers:

- 🔴 **Key** means the event is part of the pivot fact or is a key fact for or against the client.
- 🟡 **Relevant** covers context, pattern evidence, or support for a secondary argument.
- ⚪ **Background** marks events that are useful for completeness but are not going in the brief.

The pivot fact and key facts are the ones recorded in the matter's case theory. A fact that hurts the client can be tagged 🔴 just as a helpful one can.